On the Claude API, a logistics firm prototyped a dispatch agent with Claude Mythos 5.1 that chats with planners while a slow route calculation runs. Now the firm wants to move the agent to Claude Platform on AWS and asks whether the model choice carries over.

The behavior comes from async tools in Claude Managed Agents (beta), which let an agent respond during its tool calls. Claude Mythos 5.2, Mythos 5.1, and Mythos 5 support async tools on the Claude API and on Claude Models on Google Cloud (Anthropic managed). None of the three is listed for the feature on Claude Platform on AWS.

That gap is the only difference between the platforms' lists: 14 models against 11. The firm can stay on a platform that lists Mythos 5.1, or move to AWS with a listed model such as Claude Fable 5.1 or Claude Opus 5.6.